# Incident log: containing a suspect session on a Docker Compose host

This annotated log follows an administrator of a self-hosted Claude Managed Agents server that runs on Docker Compose. A session has started making network calls that nobody expected, and she suspects its sandbox, the container where the session's tools run, is compromised.

**Entry 1.** She pauses the session's own agent before anything else. Here that agent is a coordinator. Had she skipped this, a new sandbox could have repeated the same tool call.

**Entry 2.** She checks whether the session has ended. For an ended session, stopping the sandbox can delete its files, so she would have to choose up front whether to copy them, knowing that the suspect code keeps running during the copy. She also notes that any memory edits the worker hasn't uploaded yet will be lost.

**Entry 3.** She kills the container by its session label:

```bash
docker kill $(docker ps -q \
  --filter label=cma-server.session=sesn_local_011CZkZAtmR3yMPDzynEDxu7)
```

Her first attempt matches nothing. She rechecks the session ID and the Docker host, finds she was on the wrong host, and reruns it.

**Entry 4.** With her administrator credential, she force-stops the work item, the session's entry in the environment's queue, using the Python SDK:

```python
client = Anthropic()

work = client.beta.environments.work.stop(
    "sesn_local_011CZkZAtmR3yMPDzynEDxu7",
    environment_id="env_local_01595EKxaaTTGwwY3kyXdtbs",
    force=True,
)
print(work.state)
```

The state reads `stopped`, and the worker's token for this session is now ended. A `404` error is what a deleted session would have returned.

**Entry 5.** She lists every credential the sandbox could read, including the environment key of the worker that polls for work, then revokes and replaces each. The server API key gets particular attention, since code holding it can unpause agents.